A procurement manager at an insurance company receives a request from the operations team for a platform to build internal apps. Her company has already committed spending to Anthropic, and she wants to know whether that money can cover the purchase.

For Base44, an app-building platform powered by Claude, it can. Base44 is available through the Claude Marketplace, and the listing says, "If you have an existing Anthropic commitment, you can apply it here." The listing also states, "Everything runs on your existing Anthropic credits." The condition is that the organization already has an Anthropic commitment, which this insurer does. As a next step, the listing directs buyers to contact the team to find the right path for their organization.